Enterprise Frontier Safeguards (EFS) for Claude is currently a beta offering. Its availability falls under the agreement that a customer has with Anthropic. Examples of such an agreement are the Internal use only terms, the Commercial Terms of Service (https://www.anthropic.com/legal/commercial-terms), and the Service Specific Terms (https://www.anthropic.com/legal/service-specific-terms).